**Q: Our Claude Security project owner is leaving the company. The project is private, so I assume it just becomes unreachable?**

It doesn't get orphaned. When a project's owner is removed from your organization, Claude Security (beta, Enterprise plans) passes the project to someone who holds the Full role on it, which is the role that manages findings, settings, and access. If no one has Full, ownership goes to your organization's Primary Owner or an Owner, and that happens even for a private project.

Be aware of what the handover exposes: the new owner can see the project's findings, including findings for repositories they can't access on GitHub. One exception applies to paused projects, which keep the old owner until scanning resumes or someone with the "Manage all projects" permission transfers them.